A market research assistant built on the Claude API searches the web, opens pages, runs analysis scripts, and edits report drafts. Its developer uses her own encryption key and wants to know whether data the tools leave stored is protected by it as well.

With customer-managed encryption keys (CMEK) on Claude Platform, tool data stored at rest is encrypted with the customer's key for these features:

- web search and web fetch
- code execution, bash, and text editor
- MCP connector (beta)
- structured outputs
- advisor tool (beta)
- computer use and browser use
- context management (beta)

Her search, fetch, code, and editing tools all appear in that list. If she adds structured outputs, one limit applies: they are turned off in CMEK organizations for Claude Fable and Claude Mythos models.